**Max size for an MCP tool result on self-hosted Claude Managed Agents? Does it truncate?**

The limit is 8 MiB, and an oversized result is refused, not shortened. When an MCP tool returns more than 8 MiB to a self-hosted Claude Managed Agents server, the model reads an error in place of the result.

That differs from how the same server treats custom tools, where long text in a result is cut with no warning. If one of your MCP tools can produce very large output, have it return less per call so that each result stays within 8 MiB.